**Which directory to work in for the final retention change**

Location and shell state both matter when you put workspace retention back on a restored self-hosted Claude Managed Agents deployment. Kubernetes operators work from the top directory of the running release's archive and pass that release's values files to `helm upgrade` for the sandbox chart. Docker Compose operators work in that release's Compose directory, export `COMPOSE_FILE` if they did so for the stack, and leave `CMA_SANDBOX_WORKSPACE_KEEP`, `ANTHROPIC_BASE_URL`, `ANTHROPIC_AUTH_TOKEN`, and `ANTHROPIC_API_KEY` unset. Expect running sandboxes to stop there when `docker compose up --build -d` applies the value.